**Test plan: a component that reads Linked billing status**

*Scope.* The component calls `GET /v1/user_profiles/{id}` to learn whether a customer is still linked under Linked billing in Claude Platform OAuth, and it can unlink through `POST /v1/user_profiles/{id}/unlink`. The feature is a Beta Service, so its endpoints, parameters and behavior can change. Two fields matter here: `connection_status`, which describes the state of the link, and `last_revoked_reason`, which says why a connection ended.

*Case 1: null status.* Feed a response where `connection_status` is `null`. Expect the component to report unknown, neither linked nor unlinked.

*Case 2: unfamiliar status type.* Feed a `connection_status` whose `type` is absent from the component's known list. Expect unknown again.

*Case 3: unfamiliar reason.* Feed a `last_revoked_reason.type` that the component has never seen. Expect it to be handled as `other`. The fallback differs from cases 1 and 2, so assert the exact value.

*Case 4: `503` on the status check.* Expect a retry with backoff.

*Case 5: `503` on unlink.* The failed call might have ended only part of the connections. Expect one revocation request, sent to `auth.claude.com` with the app's client authentication, for every `connection_id` stored before the failure.

*Case 6: relink after case 5.* Store a new connection after the failed unlink. Expect it to survive, because revoking the earlier IDs doesn't touch it.

*Case 7: late recovery.* Advance the clock more than a day past the failed unlink. Expect revocation requests rather than a repeated unlink. A repeat at that point can return `200` with an empty list while leftover connections keep OAuth tokens or billing access.